The only admin of a recipe app's Claude Platform organization travels often and fears that restricting access to office networks will leave no way to fix a mistake from the road. IP allowlisting (beta) blocks admins too, but it offers an optional way back in.

Anthropic recommends selecting **Allow admins to access this settings page from any IP address** in the Claude Console. The claude.ai equivalent for Claude Enterprise is **Allow owners to access this settings page from any IP address**. With it selected, an admin (an owner in claude.ai) can fix the list from anywhere. From a disallowed address, only the allowlist settings are reachable.

The trade-off is a security one: an attacker who compromises an admin's or owner's session could update the allowlist from a remote location.